How should the audit of a ski-resort trip planner end? The developer checked whether the app, built on Claude Mythos 5.1, loses reasoning by editing earlier turns, and she is stuck on the final page of her preserved-thinking migration report.

The second-to-last section states what was set where: the production setting (`"error"` or `"drop_block"`), the CI replay, and the alert. The last section, "Next step / approvals needed", depends on the findings. When work remains, it asks for what is outstanding, such as a measurement budget or an eval that a fix requires first. When the replayed slice of conversations carried thinking on most turns and nothing was dropped, the entry is "no changes recommended". That result counts as a success, and the report says it plainly.